At the agency where Henrik administers servers, the hosting platform allows only two minutes between asking a process to stop and killing it. Since he added a 15-minute shutdown delay to his runners, the end-of-session script that archives work has stopped running during restarts.

Henrik's Claude Code self-hosted environment (public beta on Team and Enterprise plans) uses `--defer-shutdown-max-min 15`, a flag from Claude Code v2.1.238 onward. At default settings the runner then needs a stop timeout of 15 minutes plus 155 seconds. If the host's stop timeout runs out before the runner finishes, the sessions it still holds miss their `post-session` lifecycle hook, which is where his script runs.

An operator who can't give the stop timeout the full sum should leave `--defer-shutdown-max-min` unset. Henrik removes the flag. The runner now drains on the first signal and needs up to 80 seconds at defaults, which fits his two minutes.